# "Can't we just use the thread pool?" A conversation at the whiteboard

Mira and Dan were adding Claude's computer use toolset, `computer_toolset_20260801`, to a service that calls `claude-opus-5-6` through the Messages API.

**Dan:** We already run parallel tool calls in a thread pool. These responses look identical.

**Mira:** The shape is the same, but this is a batch action. Claude plans a short sequence, say click, type, screenshot, and returns it in one response. We have to run the blocks one at a time, in the order they sit in `content`.

**Dan:** What breaks if we don't?

**Mira:** Take `left_click` at `[640, 60]` followed by `type` with `"pictures of cats"`. The text goes into whatever the click focused. Later actions usually depend on earlier ones in that way.

**Dan:** And if the click fails?

**Mira:** We stop and run nothing after it. The blocks we skip still need a `tool_result` each.

**Dan:** One response I logged began with a sentence, "I'll open the web browser to find a picture of a cat."

**Mira:** That's a `text` block, and it can share a response with calls. Yours was followed by `left_click` with `{"coordinate": [512, 742]}` and `screenshot` with `{}`, both carrying `"toolset_name": "computer"`. The executor walks the `tool_use` blocks.

**Dan:** Our approval prompt fires between turns, once the results are in. Is that enough for something like accepting terms of service?

**Mira:** No. One batch can carry a multistep action all the way through in a single turn. If a person confirms consequential actions, the check goes before each block runs, inside the same loop that executes them.

Dan crossed out the thread pool on the diagram and drew a `for` loop with the confirmation check at its top.